**Is `display` a top-level request parameter? I want readable reasoning back from Claude and can't tell where it goes.**

It sits inside the `thinking` object of a Messages API request, beside `type`. The value `"summarized"` puts a readable summary into each thinking block, useful for debugging a prompt or showing users how Claude reasoned. You get a summary, never the raw thinking. In Python, branch on `block.type`: summaries are in `block.thinking`, and the answer is in `block.text`.

```python
import anthropic

client = anthropic.Anthropic()

response = client.messages.create(
    model="claude-opus-5-6",
    max_tokens=16000,
    thinking={"type": "adaptive", "display": "summarized"},
    messages=[{"role": "user", "content": "Is 1,001 a prime number?"}],
)

for block in response.content:
    match block.type:
        case "thinking":
            print(f"Thinking: {block.thinking}\n")
        case "text":
            print(f"Answer: {block.text}")
```